**Embedded sites in MCP Apps: do they work with a Community listing? With a server on my laptop?**

Claude blocks the origin in both cases. An embedded site is a website your MCP App loads in an `<iframe>` inside its view, and it won't load for a directory connector whose Connectors Directory listing is Community, nor for a local server.

One exception affects your laptop setup. A server on your own machine that Claude reaches through a tunnel URL counts as a custom connector rather than a local server. Custom connector rules then apply: the site loads only after the user allows its origin in a conversation, and the feature is available to a limited set of organizations and not in every conversation.